# Choosing OAuth settings for a server in the MCP Inspector

The MCP Inspector configures OAuth per server, through `oauth` fields in that server's catalog entry. Work through these questions in order.

**Is the connection standard OAuth or enterprise-managed?** Setting `oauth.enterpriseManaged` to `true` routes the connection through the enterprise identity provider (IdP), a mode abbreviated EMA, in place of standard OAuth. Two fields apply only in that mode:

- `oauth.clientPrivateKey` holds a PKCS#8 PEM or a private JWK for `private_key_jwt` client authentication at the resource authorization server. It is kept in the secret store.
- `oauth.expectedIssuer` pins the resource authorization server that the client credentials belong to.

**Do you have a static client?** Put its ID in `oauth.clientId`. A confidential client also needs `oauth.clientSecret`, which goes to the secret store and stays out of the file. List the scopes to request in `oauth.scopes` as one string.

**Are the advertised endpoints the ones you want?** The authorization server's metadata names an `authorization_endpoint` and a `token_endpoint`. Replace the first with `oauth.authorizationUrl` and the second with `oauth.tokenUrl`.

**Does the authorization request need more parameters?** Add query parameters through `oauth.authorizationParams`. Reserved keys are dropped, and the Inspector warns about them.

**What should happen on `403 insufficient_scope`?** `oauth.onInsufficientScope` sets the step-up policy. Leave it at `reauthorize`, the default, or choose `throw`.

**Do you want DPoP-bound tokens?** Set `oauth.dpop` to `true` to request them. Because the default is `false`, the field appears in the saved file only when it is `true`.